**A catalogue of coding errors the icd10-cm-skill is written to avoid**

The icd10-cm-skill, from Anthropic's Claude for Healthcare plugin, splits ICD-10-CM diagnosis coding into two steps: deciding which conditions belong on the claim, then finding the exact code for each. It observes that coders lose claims at both points, either by listing the wrong conditions or by coding the right condition at the wrong specificity. The errors below fall under those two headings.

**Wrong conditions**

- *Coding an uncertain diagnosis.* In outpatient coding, anything marked "probable", "suspected" or "rule out" is never coded. The presenting symptom takes its place.
- *Coding history.* A condition that appears only as history and was not treated at the visit stays off the claim.
- *Putting a wellness code on a problem visit.* Z00.0x belongs only on an actual scheduled physical.
- *Overlooking a first-listed Z-code.* The first-listed diagnosis is the reason for the visit. For a visit that is itself aftercare, screening or follow-up, the Z-code holds that position, as with Z47.x for orthopedic aftercare or hardware removal, Z48.02 for suture removal, and Z00.0x for a scheduled wellness exam.

**Wrong specificity**

- *Stopping at the category.* J45, F32, E11 and N20 alone are bare categories and are not billable. The skill tells Claude never to output one and to carry every code to its full billable length.
- *Discarding documented detail.* A note reading "acute on chronic systolic heart failure" calls for I50.23. Coding it as I50.9 is under-coding, which the skill says loses exactly as much as inferring detail the note lacks.